A team builds a translation tool that calls several Claude models through one shared request function. To speed things up, they add a single switch that skips the model's reasoning step everywhere, and some requests are then rejected.

Support for disabling thinking on the Claude API differs by model. Some models accept a setting that turns thinking off, or one that turns off only up-front thinking (the reasoning that comes before a reply's first visible output), and they accept it at some effort levels. Other models reject the setting. Effort is the control for how many tokens the model spends.

The switch therefore has to be decided per model and per effort level. For each model the tool uses, the team looks up in the current thinking documentation whether the setting is accepted at the effort level being sent, and applies it only for those combinations.